Changing "twelve (12)" to "twenty-four (24)" is a word-level edit, and it is preferred over replacing a phrase. Turning "paid by the Buyer" into "paid and payable by the Buyer" is a phrase-level edit, preferred over rewriting the sentence. Splitting a compound condition with "(a)" and "(b)" restructures a subclause, which comes ahead of swapping the sentence, and swapping a sentence comes ahead of swapping the whole clause. This order for contract redlines is set by the nda-review skill, which belongs to Anthropic's commercial-legal plugin.